**Okay, I did the responsible thing: webhook arrives, I call `client.beta.sessions.retrieve()` in Python, and then I look for `stop_reason` on the result. Nothing. Is my SDK out of date?**

Your SDK isn't the cause. A Claude Managed Agents session object has no `stop_reason` field, and the webhook payload leaves it out too. The value lives in the session's events. After a `session.status_idled` webhook, list those events, find the latest `session.status_idle` event, and read its `stop_reason`.

The check matters because that webhook covers two situations: the agent is awaiting input (a tool approval, a custom tool result or the next message), or it has paused at its session budget. If `stop_reason` is `budget_reached`, further `user.message` events return a 400, and only changing or removing the budget resumes the session.